**Q: Memory store webhooks on the Claude API: created, updated and deleted, I assume?**

Not quite. The three memory store event data types in the Claude API's beta webhooks cover created, archived and deleted. `BetaWebhookMemoryStoreCreatedEventData` uses the `type` value `memory_store.created`, `BetaWebhookMemoryStoreArchivedEventData` uses `memory_store.archived`, and `BetaWebhookMemoryStoreDeletedEventData` uses `memory_store.deleted`. Their other fields are identical:

```json
{
  "type": "memory_store.archived",
  "memory_store_id": "...",
  "organization_id": "...",
  "workspace_id": "...",
  "id": "..."
}
```

`memory_store_id` is the ID of the memory store that triggered the event. Prefer it to `id`, a deprecated field that the resource-named one replaces.